The `admin` role is one example of a role that can manage encryption keys in a Claude API organization. Members with such a role usually receive an email from Anthropic when a customer-owned storage bucket fails or recovers, and having a key isn't required for that. Members who can manage encryption keys usually get email as well when a customer-managed encryption key fails or recovers. The emails are in addition to the `external_storage.*` and `external_key.*` events of organization webhooks (beta).